A published version of a Claude plugin stays as it is in the organization's library while its creator keeps editing. On Team and Enterprise plans, later edits reach the organization only when the creator publishes again with **Publish to org**. Direct sharing behaves differently: people who have a shared plugin turned on get the creator's new version wherever they use Claude.